**Quick checklist for a code review, please: which differences between turns can I ignore if I want Claude's earlier thinking to stay usable?**

On Claude API models with preserved thinking, such as Claude Opus 5.6, thinking blocks that you send back go through a prefix check. It fails when `system`, `tools`, or an earlier message changed after Claude wrote a block. Four kinds of difference are safe to wave through:

1. Request parameters other than `system`, `tools`, and messages, for example `effort` or `max_tokens`.
2. JSON formatting and key order.
3. `cache_control` markers.
4. A tool marked `defer_loading: true`, as long as nothing has referred to it.

Changes to the compared content need attention in review, even one as small as a single word in a tool description.